**So I've got a prototype on Claude Managed Agents that I love, and my company buys Claude through the Google managed offering. Can I run it there, or at least rebuild it with the MCP connector?**

Unfortunately, both routes are closed. Claude Models on Google Cloud (Google managed) doesn't support Claude Managed Agents. It also leaves out three pieces of agent infrastructure: Agent Skills, the MCP connector, and programmatic tool calling. Among server-side tools, code execution, web fetch, and advisor are unsupported.

Tool use through the Messages API is supported on this offering, including the bash, browser use, computer use, memory, text editor, and web search tools. Note the difference between the two web tools: web search is available, and web fetch is not.